**Built-in verification options for Claude, compared**

Before designing a custom check, it helps to know the verification support that already exists. Delba de Oliveira's July 22, 2026 article on verification loops in Claude Code lists six common features and approaches. A verification loop is a cycle in which the agent checks its own work and fixes what fails.

| Option | What it is | What it does |
|---|---|---|
| `/verify` | A built-in skill | Builds, runs and observes the changes in your application |
| Toolchain | Any tool you provide, such as a linter | Claude aims to catch and act on its error codes and warnings |
| Code Review (research preview) | A managed multi-agent service | Runs an automated review pass on PRs in the repos you enable |
| GitHub Actions | A job you define that invokes Claude with a verification skill | Fires the same checks you run locally on every push or PR |
| Spec validation | A skill | Helps verify each change against a markdown spec in the repo and looks to fix violations |
| Rubrics in Claude Managed Agents (beta) | A managed agentic service | Verifies outcomes against a rubric using a separate grader agent |

Three of these carry details worth remembering. For the toolchain approach, a good practice is to list your exact build and test commands in CLAUDE.md, so that Claude doesn't have to infer them. With Code Review, a finding can be fixed manually and pushed, or you can close the loop by commenting @claude on it, but the second route works only if GitHub Actions is already set up and configured. With rubrics, failures loop back for rework automatically.